The developer of a farm-equipment maintenance portal runs Claude through Claude Platform on AWS. He is writing a scheduled job to collect organization events and has been stuck for a day on a ticket titled "get a key for the events job".

The ticket can be closed, because no key is involved. A Claude Platform on AWS organization creates neither of the Compliance API's key types, the Compliance Access Key or the Admin API key. Once the Compliance API is enabled, the organization reads the Activity Feed with AWS credentials.

What the job requires is an IAM permission: the calling principal needs the `ListComplianceActivities` action. He adds it to the identity that the scheduled job runs as. It is a separate action from `UpdateComplianceSettings`, which is the one needed to enable the Compliance API in the first place.